**Stopping user messages from supplying fetchable URLs**

Unless told otherwise, the web_fetch tool of a Claude Managed Agents agent may fetch a URL that appears in a user message's text. Turning that source off is an all-or-nothing choice, since `only` and `except` lists are not accepted for it. The switch is `user_input` inside the tool's `url_sources`: set it to "none" to drop the source, or leave it at "all". Object spellings such as `{"type": "all"}` work as well as the short strings. Requests to `POST /v1/agents` must carry the beta value `managed-agents-2026-04-01`.

```json
"url_sources": {"user_input": "none"}
```